**Capacity planning when migrating from Claude Opus 4.8 or earlier**

Before shifting traffic to Claude Opus 5.6 from Claude Opus 4.1, 4.5, 4.6, 4.7 or 4.8, find out whether your organization relies on a commitment for its capacity. If it does, capacity for the new model has to be planned on its own. The reason is that Claude Opus 5.6 lacks support for Priority Tier.